**Our agent adds and removes tools between turns. Will Claude Mythos 5.2 object, and which model should I test against?**

It can object. Claude Mythos 5.2 applies a prefix check, which fails if you change `system`, `tools` or earlier messages mid-conversation and then send thinking blocks back. A request that fails it gets a 400 error. On Amazon Bedrock, that error is a breaking change from Claude Mythos 5.1.

Since your code edits `tools` between requests, run the prefix check test against `claude-mythos-5-2`. Use the `thinking-binding-controls-2026-08-01` beta header with `prefix_mismatch_behavior: "drop_block"`, log `input_transformations`, and fix every `prefix_binding_mismatch` entry. Keeping the conversation history append-only also keeps the prompt cache warm.